Late on a Friday, an administrator at a travel agency edited the Claude Desktop on 3P configuration to block one plugin MCP server. She typed the address as a single string instead of a list. In the policy supplied to Code sessions, her address is missing and a lone asterisk stands in its place.

The asterisk comes from how the app handles a malformed `deniedPluginMcpServers` value. When the value is not a list, or when the list holds an entry that the app can't read, the app sets a `deniedMcpServers` list with just one entry, `*`. That pattern matches every URL, not only the one she meant to block.

The fix is to make the value a list and correct any unreadable entry. The app then sets `deniedMcpServers` to hold her entries.